**Q: I've estimated for years, and I'd expect setup to be re-spread for every quantity on a multi-quantity quote. Does the Claude for Manufacturing quoting skill work that way?**

Yes. The quote-build skill tells Claude to recompute setup amortization at each quantity the customer asked for. Setup is the one-time cost of preparing a machine for the job, and amortizing it means dividing that cost across the units, so a request for 100 and 1,000 pieces needs the division done once for each quantity. The skill's cost-buildup reference calls this "the most common arithmetic error in hand-built quotes and the easiest to get right mechanically."